**Troubleshooting: no spreadsheet appears after an `xlsx` Skills request**

Applies to: the Python SDK's beta Messages API (`client.beta.messages.create`) with the Anthropic-managed `xlsx` skill, as used in the Claude Cookbook tutorial "Introduction to Claude Skills" (October 14, 2025). Here `excel_response` is the object that the call returns.

**Symptom: the Jupyter cell has shown `[*]` for a minute.**
This is normal. Generating an Excel file with charts and formatting usually needs 1-2 minutes, and `[*]` marks a cell that is still running. Do not interrupt it.

**Symptom: the call finished, but nothing new is on disk.**
The request alone does not save anything locally. Claude builds the file in its code execution environment, and your application must pull the `file_id` out of the response and fetch the file through the Files API.

**Symptom: the response contains no file IDs.**
Confirm that IDs exist before any download, and print the block types when they do not. `extract_file_ids` comes from the cookbook's own `file_utils` module.

```python
file_ids = extract_file_ids(excel_response)
if not file_ids:
    for i, content in enumerate(excel_response.content):
        print(f" {i}. {content.type}")
```

**Next step: read what the blocks say.**
Block types give only an outline. To see their contents, print the text of `"text"` blocks and the name and input preview of `"tool_use"` blocks, then check how many tokens the request consumed:

```python
for content in excel_response.content:
    if content.type == "text":
        print(content.text)
    elif content.type == "tool_use":
        print(content.name)
        if hasattr(content, "input"):
            print(str(content.input)[:200])

print(f"Input: {excel_response.usage.input_tokens}")
print(f"Output: {excel_response.usage.output_tokens}")
```